**Worked example: routing product feedback after a latency test (Python SDK)**

A team sorts short customer comments into three labels with Claude Haiku 5.5 on the Messages API. They first ran the task at `low` effort, timed it, and found it still too slow. That measurement puts the task in one of the two situations where turning off thinking is appropriate. The other is running code that was built and tested without thinking, until it can be retested.

Claude Haiku 5.5 accepts the value `"disabled"`:

```python
client = anthropic.Anthropic()

prompt = (
    "Label this comment as praise, complaint, or question. "
    "Reply with the label only: The export button stopped working."
)

response = client.messages.create(
    model="claude-haiku-5-5",
    max_tokens=1024,
    thinking={"type": "disabled"},
    messages=[{"role": "user", "content": prompt}],
)

for block in response.content:
    if block.type == "text":
        print(block.text)
```

The `thinking` argument is what changes the behavior. With `"disabled"`, Claude Haiku 5.5 does no thinking anywhere in the turn. It begins the answer immediately, or its first tool call if it uses a tool, and `response.content` holds only text and tool calls, with no reasoning blocks. The loop prints the text blocks.

Effort still matters in two ways. It continues to apply to the text and tool calls after thinking is off. It is also a limit: Claude Haiku 5.5, like Claude Opus 5, takes `"disabled"` only at `high` effort or lower.

To run this task on Claude Sonnet 5.5, change two arguments together: `model="claude-sonnet-5-5"` and `thinking={"type": "between_tools"}`, again at `high` effort or lower. The rest of the call and the print loop stay the same.